**Q: Anthropic's CI jobs went up 25x in six months. Big hiring wave, I assume?**

No. Sachin Malhotra, writing in September 2026 about continuous integration (CI) at Anthropic, said the company added only a nominal number of engineers. He traced the 25x increase in CI jobs over six months to other causes: code was being written faster, review of pull requests (PRs) had accelerated, and the number of tests across Anthropic's codebase grew 10x. For anyone trying to check the arithmetic, he noted that not every test runs on every PR at Anthropic. A test selection service chooses which tests run on each change.